**I've noticed AI chatbots can talk about nearly anything, yet sometimes they state a wrong answer with total certainty. How can both be true?**

Both traits come from how generative AI is built. It is trained on massive amounts of text and then refined to follow instructions. That breadth of training is the reason it can discuss almost any topic you raise, and the same process is the reason it can sound confident even when it is wrong. Claude Academy's AI Fluency for K-12 Educators course pairs these two points deliberately. For a teacher, the practical consequence is that a fluent, assured tone does not tell you that an answer is correct, so answers that matter need checking.